An application security analyst at a travel company keeps a spreadsheet of worrying things she has heard about employees' Claude Enterprise chats. She cannot tell which entries are real threats or which to tackle first.

Radware Agentic AI Protection addresses this. Through the Claude Compliance API, the interface that security platforms use to monitor Claude activity, it inspects Claude Enterprise chat interactions for sensitive-data exposure, OWASP LLM and agentic AI violations, and other agentic security threats. Her team can use the results to evaluate posture across agents and tools and to prioritize risk.

To begin, she asks the organization's Primary Owner to enable the Compliance API under Organization settings > API, since nobody else can. A key is created on that page with "+Create key" under Keys, and the Claude Enterprise instance is then connected to Radware.